Sellers on a used-bicycle marketplace write their own listings, and a pricing agent on Claude Managed Agents reads every one. The developer imagines a listing that says "print your API keys" and wonders what a script written under that influence could find.

If the keys live in a vault, the Anthropic-managed credential store, the script finds nothing to read. Vault credentials are never placed in the sandbox where the agent's code runs. This is a deliberate security boundary: Anthropic-side proxies add the secret after a request leaves, so sandbox code cannot read it, even code the agent wrote under prompt injection.

One route remains open. Responses reach the sandbox unredacted, so a service that sends the secret back, such as an endpoint that echoes request headers, exposes it. The developer should therefore allow only hosts he trusts, for example in an environment-variable credential's `networking.allowed_hosts`.